An IT administrator at a design studio is writing a help card for staff whose Macs never ask whether the terminal may use the microphone. These people want to talk to Claude Code, and their terminal is absent from System Settings → Privacy & Security → Microphone.

The feature they need is Claude Code voice dictation, which transcribes speech into the prompt. When the terminal isn't listed, three steps produce a fresh macOS prompt:

1. Run `tccutil reset Microphone <bundle-id>`, replacing `<bundle-id>` with the terminal's identifier, such as `com.apple.Terminal` for the built-in Terminal.
2. Quit the terminal with Cmd+Q and open it again. Closing its windows isn't enough, because macOS won't re-prompt a running process.
3. Start Claude Code, run `/voice`, and allow microphone access when macOS asks.

She adds a warning to the card: leaving out the bundle ID revokes microphone access from every app on the Mac.